**Claude button: status and limits on its look**

The Claude button starts sign-in or Linked billing and is part of Claude Platform OAuth. That service is a Beta Service: prerelease software whose endpoints, parameters and behavior can change, and which might not be suitable for production use. A developer controls two aspects of the button's appearance, its size and the choice of the light or dark version. Everything else named in the design is fixed: the font, the colors, and how large the logo is compared with the words.